**What "Not copied to your storage" tells you**

Reviewing workspace settings for an invoice-matching agent, an engineer notices one field reads **Not copied to your storage** and can't tell whether that's a valid choice or an unfinished setup.

The field is **Safety Case and Transcript storage**, in Enterprise Frontier Safeguards (EFS, in beta). It sets where Anthropic sends Safety Cases and Transcripts, the readable copies of prompts and responses. The value means Anthropic doesn't copy either one to your storage. Whether you can leave it that way depends on the platform:

- **Claude Platform:** the setting is optional. Without a bucket, your team gets Safety Cases only if your organization has access to the Safety Cases API.
- **Claude Platform on AWS:** EFS requires it.
- **Claude Models on Google Cloud (Anthropic managed):** EFS requires it.

On the latter two, the engineer must select the company's bucket.